Three engineers maintain a bot that triages bug reports for a mobile game studio. Its instructions and sandbox settings are buried in one-off Go scripts, and nobody can tell from the repository which script last changed them.

For Claude Managed Agents, the recommended approach is to define agents and environments as files under version control and sync them with Anthropic's `ant` CLI:

```bash
ant apply
```

An agent holds the model, system prompt and tools, and an environment holds settings such as networking. With both in files, the team reviews changes the way it reviews code.

Responsibilities divide in two. The CLI owns the control plane, meaning creating and updating those definitions. The application owns the data plane, meaning sessions: the Go service calls `client.Beta.Sessions.New` with the stored agent ID for each bug report and leaves creation and updates to `ant apply`.